**Q: I copied the tool's name straight from the Claude Code transcript into a deny rule, so it can't be a typo. Why does it say the rule matches no tool?**

The label a tool shows in the transcript isn't necessarily the name that permission rules match on. Claude Code expects each tool's canonical name, and a deny rule that uses the transcript label instead of the canonical name isn't applied to that tool. It triggers the same warning as a misspelling such as `Bsh` for `Bash`, which in an interactive session reads:

```text
⚠ Deny rule Bsh matches no tool · check for typos
```

Look the tool up in the Claude Code tools reference and put the canonical name listed there into the rule. Running `/permissions` and selecting the rule shows where it's defined.